Rosa runs marketing for a small chain of yoga studios. Her campaign pages live in Unbounce, and she wants to know whether she can write and look after them while working in Claude.

The Claude marketplace lists a plugin for that purpose, called Unbounce Landing Page Builder. Its listing sits at claude.com/marketplace/plugins/unbounce-landing-page-builder and describes it in one line: "Author and manage Unbounce landing pages through Unbounce MCP." The line names both jobs Rosa has in mind, which are creating pages and managing them, and it says the plugin does this work by way of Unbounce MCP. To get it, she opens the listing and uses the "Add to Claude" button, which opens in a new tab.